**Making MCP app tools easier for Claude to reason about**

Claude handles narrowly scoped UI tools far better than an all-purpose one, according to Anthropic's guidance for MCP apps, which are MCP servers that render interactive widgets inside a conversation. The practical result is a simple chain: one tool leads to one focused widget, which produces one clear result shape. A developer tempted to pack every function into a mega-widget is told to resist the urge. This advice is the "one widget per tool" note in the build-mcp-app skill, found in the mcp-server-dev plugin of the claude-plugins-official repository.